**Evaluation dataset (prompt evaluation with the Claude API)**

An evaluation dataset holds the inputs that get fed into a prompt under test. In prompt evaluation for the Claude API, as described in Claude Academy's "Building with the Claude API" course, every pairing of a prompt with an input is run, and the results of that run are analyzed. For the course's AWS coding prompt, each input is a task description, so one prompt paired with three tasks yields three runs to examine.